**`stop_details`, `transport` and `token` in Anthropic Python SDK 1.10.0**

`stop_details` was added to Managed Agents session idle events in version 1.10.0 (2026-09-30) of the Anthropic Python SDK, together with a refusal stop reason. Managed Agents session errors gained repository error types in that release. In the MCP (Model Context Protocol) tunnels beta, `transport` became a read-only object on Tunnel, and the create response began returning `token`, the one-time relay token.